Switching a shadow on or off in the live preview of a design playground comes down to one conditional assignment on the preview element `el`. A true `state.shadow` produces a shadow string from three state values, and anything else yields `'none'`:

```javascript
const el = document.getElementById('preview');
el.style.boxShadow = state.shadow
  ? `0 ${state.shadowY}px ${state.shadowBlur}px rgba(0,0,0,${state.shadowOpacity})`
  : 'none';
```

This logic is part of `renderPreview()`, the sample function in the design-playground template of the playground skill, shipped in the Playground plugin of anthropics/claude-plugins-official.